**For a multiday build on Claude Fable 5, is "review your work and fix any mistakes" at the end of the prompt enough quality control?**

There is a better pattern. That line asks for self-critique, where the agent that did the work also judges it. For long-running Claude Fable 5 tasks, separate verifier subagents with fresh context tend to outperform self-critique. A verifier subagent is a second agent that checks the output without carrying the builder's working history.

Make self-verification an explicit part of the long-run prompt as well. Tell Claude Fable 5 to set up a method for checking its work, to run that method at an interval you choose while it builds, and to have subagents verify the results against the specification.